When you have a Claude Code CLI session open and want tasks scheduled inside that session, running locally on your computer, the feature to use is `/loop` and in-session scheduling. If the work should run in the cloud instead, Claude Code has cloud scheduled tasks, a research preview feature previously named routines. The two differ in where the work happens: your machine for `/loop`, the cloud for the former routines.